Model gateway buffering is the thing to disable when a self-hosted Claude Managed Agents server streams its replies and only the long ones fail. A reply that buffering holds past `limits.stream_idle_timeout` (5 minutes by default) makes the server retry until the turn fails, and each attempt might be billed. Where buffering can't be disabled, turn off streaming instead, which requires the `gateway` provider, raised read timeouts and `inference.gateway.streaming` set to `false`.